An organization handling protected health information (PHI) on the Claude API needs one data handling arrangement for it, not two. Zero data retention (ZDR) is unnecessary in addition, because the appropriate arrangement works differently: in place of a requirement for immediate deletion, it guards PHI over its whole lifecycle with encryption, access controls, and audit logging. That wider set of safeguards is HIPAA readiness.